**Path refusals that call for an upgrade**

On macOS, Claude Code may refuse to read a file, such as a screenshot dragged into the prompt, even though nothing is rewriting it; the remedy is upgrading to v2.1.273 or later. On Windows, when Claude Code runs in an AppContainer or restricted-token sandbox and every file gets a refusal such as `Refusing to read /path/to/file`, move to v2.1.265 or later.